**We multiplex several users through one worker and key history by a shared session ID. Could that explain thinking block failures on Claude Haiku 5.5?**

It could. Shared session keys and multiplexed users create a path for a `thinking` block generated in one conversation to be replayed inside another. On Claude API models with preserved thinking, a block's `signature` is bound to the conversation that produced it: that conversation's `system` prompt, its set of `tools`, and all the messages before the block. The API recomputes this record from your request, and another conversation's history won't match, so the reasoning is dropped (`drop_block`) or the request fails (`error`).

Trace how history is looked up and confirm that a block can only ever be sent back within its original conversation.